**Design note: growing from one legal Project in Claude to several**

*Starting point.* A Project in Claude holds persistent context. Once a playbook, template and term list are uploaded, Claude draws on them automatically in every conversation within that Project, so nobody restates the review standards contract by contract. High-volume work such as NDA review benefits for that reason.

*Order of rollout.* Begin with the process that is documented best, because the standards guide that Claude writes is stronger when the playbook is thorough and the templates are current. A process that still runs on informal tribal knowledge is a candidate for formalizing first, after which Claude can systematize it.

*Adding contract types.* After the NDA workflow is running, the approach can be replicated for MSAs, vendor agreements, employee contracts and other high-volume agreements. For MSAs, the pattern is a separate standards guide and a new Project. Upload the MSA playbook and template with a request such as:

> I'm uploading our MSA playbook and template. Create a separate standards guide for MSA reviews following the same structure as the NDA guide, and give me project instructions I can use for a new MSA Review Project.

*Second use for the guide.* A standards guide also serves as raw material for onboarding. Claude can turn it into a training document for new associates that explains the review philosophy, walks through the workflow and includes annotated examples. One way to scope the request is to ask for 3-4 annotated examples of common issues, in a form that associates can reference during their first few weeks.